**Review comments on a plan to turn off Anthropic Human Review**

A team proposes turning off Anthropic Human Review, the review of automated safety findings by approved Anthropic staff, in a Claude Platform workspace. The plan makes four assumptions, each followed by the reviewer's comment.

**"Our app keeps using App Attest in this workspace."** This won't work. App Attest doesn't function in a workspace where Anthropic Human Review is off, so that part of the plan needs a workspace with review on.

**"We'll detect blocked Claude Managed Agents sessions when we create them."** That catches most cases. A workspace that can't run sessions usually answers a create or message request with a 400 error carrying the code `workspace_human_review_disabled`. In some workspaces, however, the request goes through and the failure comes only when the session runs. The plan has to handle both, or move the sessions to a workspace with review on, where these limits don't apply.

**"If we adopt Enterprise Frontier Safeguards, it covers our agent sessions."** It doesn't. Enterprise Frontier Safeguards lets an organization bring its own storage and do its own review, but session data from Claude Managed Agents lies outside it. Anthropic stores that data for every session, including the prompts and responses.

**"The batch jobs stop being stored once review is off."** Anthropic stores Batch API batches in both states, on and off, so the setting changes nothing on this point.